Suppose a script's API key starts getting 403 errors with `api_key_sensitive_actions_disabled` on Claude Admin API calls that used to succeed, and you suspect someone flipped **Allow API keys to perform sensitive actions** in the Claude Console. Changes to that toggle are recorded, so the suspicion can be checked. Go to the Activity Feed in the Compliance API and review the `claude_organization_settings_updated` entries. The ones that concern this toggle contain an update named `api_key_sensitive_actions_enabled`.